Going from an empty folder to a running Claude API program in C# takes four steps in a fixed order. A developer creates the console project, adds the SDK package, writes the request code, and then runs the program. The matching actions are `dotnet new console`, `dotnet add package Anthropic`, an edit to `Program.cs`, and `dotnet run`. After this sequence, the project has its `.csproj` and its reference to the package named `Anthropic`.

```bash
dotnet new console             # 1. create the project
dotnet add package Anthropic   # 2. reference the Anthropic C# SDK
                               # 3. edit Program.cs
dotnet run                     # 4. run it
```